A permission error on the Google API call from a Claude Tag Google Cloud identity connection points first to two causes. The IAM role grant may be missing or too narrow for what Claude tried to do, or a VPC Service Controls perimeter may have refused the call. This differs from a token refused by the workload identity provider, which usually traces back to the provider's attribute condition. For the bucket connectivity check, the grant must include `storage.buckets.get` on the bucket.